Settings for rating chats, disabled models, interactive content, incognito chats, location metadata, managed projects and one-time sign-in codes first shipped in Claude Desktop on 2026-12-29, in v20.10192.0. For local-file or bootstrap remote configuration, they take this JSON shape:

```json
{
  "otlp": {
    "rateChatsEnabled": "<boolean>"
  },
  "models": {
    "deniedModels": ["<string>"]
  },
  "mcp": {
    "appWidgetsEnabled": "<boolean>"
  },
  "workspace": {
    "incognitoChatsEnabled": "<boolean>",
    "locationMetadataEnabled": "<boolean>",
    "managedProjects": [
      {
        "id": "<string>",
        "name": "<string>",
        "description": "<string>",
        "instructions": "<string>"
      }
    ]
  },
  "builtinBrowser": {
    "signInCodesEnabled": "<boolean>"
  }
}
```

In plist or registry deployment, two names differ from the JSON field: interactive content is `mcpAppWidgetsEnabled`, and sign-in codes are `builtinBrowserSignInCodesEnabled`. The other five MDM keys match their JSON fields: `rateChatsEnabled`, `deniedModels`, `incognitoChatsEnabled`, `locationMetadataEnabled` and `managedProjects`.